An auction house wants an internal page that shows the whole history of its lot-cataloguing plugin, oldest release at the top. The developer's first call returns 20 entries, and they begin with last week's release.

Both surprises are defaults of the Plugins API for Claude Enterprise organizations. Every list endpoint orders rows newest first, and `limit`, the number of rows per page, is 20 unless the request sets it. Its minimum is 1. Plugin versions and marketplaces accept up to 1,000 rows per page, so she can ask for far more at once:

```
GET /v1/organizations/plugins/{plugin_id}/versions?limit=1000
```

She follows `next_page` until it is `null`, then reverses the collected rows in her own code. The ceiling of 1,000 does not carry over to lists of plugins, installation settings, or shares, which stop at 100.